**A dependency bump that changes the Claude API version**

Updating to Python SDK 2.0.0, TypeScript SDK 1.0.0 or `ant` CLI 2.0.0 moves requests from Claude API version `2023-06-01` to `2026-10-21`, Google Cloud and Amazon Bedrock clients included. The tooling reflects it: types, command flags and command output no longer contain the removed parameters or the old field names. The switch happens through the `anthropic-version` value these releases send. Bedrock offers the new version only for Claude 4.7 and later, so hold back the upgrade for calls to older models there.